**Q: How is Claude Science tracked in the beta Analytics API? I'd like both a product filter and per-person numbers.**

For filtering, `BetaAnalyticsProductFilter` has the value `science`, which is Claude Science. For per-person figures, the `BetaAnalyticsScienceMetrics` object holds Claude Science activity metrics for a single user on a given day.

The filter comes with a caveat. Use of the Claude Science plugin in chat and Cowork can be reported under `chat`, `cowork` or `chat_cowork_unified` instead of `science`. The last of these is Chat and Cowork unified, meaning Cowork's features inside claude.ai chat. A `science` filter can therefore miss plugin use that happened on those surfaces.